A message from Claude can hold both prose and tool requests, so a PHP loop checks each content block's class. `instanceof BetaTextBlock` marks text, read from `$block->text`, and `instanceof BetaToolUseBlock` marks a tool call, identified by `$block->name`; both classes come from `Anthropic\Beta\Messages`. The messages come from iterating the Claude API PHP SDK's beta tool runner, which runs the requested tools and is created by `$client->beta->messages->toolRunner(...)`.

```php
$runner = $client->beta->messages->toolRunner(
    maxTokens: 1024,
    messages: [['role' => 'user', 'content' => 'Is it sunny in Paris?']],
    model: Model::CLAUDE_OPUS_5_6,
    tools: [$getWeather, $calculateSum],
);

foreach ($runner as $message) {
    foreach ($message->content as $block) {
        switch (true) {
            case $block instanceof BetaToolUseBlock:
                echo "Calling {$block->name}\n";
                break;
            case $block instanceof BetaTextBlock:
                echo $block->text, "\n";
                break;
        }
    }
}
```